"Always process this in the United States," reads a line in the system prompt of an agent that rewrites appliance manuals in Claude Managed Agents. The developer who inherited it wants a real setting in place of that sentence.

The setting is `inference_geo`, which pins the geography that serves the agent's model requests. It goes inside the agent's `model` object:

```json
{"id": "claude-opus-5-6", "inference_geo": "us"}
```

The workspace has to permit the value. Managed Agents compares the pin with the workspace's allowlist, `allowed_inference_geos`, at three points: when the agent is saved, when a session is created from it, and on every turn that a session serves. Passing the first check therefore doesn't guarantee the later ones if the allowlist narrows. A model without geographic inference pinning answers the setting with a 400.